**Getting readable reasoning at a chosen effort level from Claude Sonnet 5.5**

To read a summary of Claude Sonnet 5.5's reasoning, a request has to ask for it, because the thinking `display` setting defaults to `"omitted"` on this model and returns thinking blocks with empty text. Setting `"display": "summarized"` fills them in. The depth of reasoning is chosen separately with an effort level. Both settings go into one Messages API call through the Python SDK's `client.messages.create`, where `client` is `anthropic.Anthropic()` and `messages` is the list of conversation turns:

```python
client.messages.create(
    model="claude-sonnet-5-5",
    max_tokens=16000,
    thinking={"type": "adaptive", "display": "summarized"},
    output_config={"effort": "high"},
    messages=messages,
)
```